Kwame mentors junior developers, and one of them is about to write her first skill for a Claude Code plugin. He wants to give her a short list of what usually goes wrong so she can steer around it.

Anthropic's plugin-dev toolkit has such a list in its skill-development skill, which names four common mistakes:

1. A weak trigger description, one that is vague, lacks specific phrases and is not in third person.
2. Too much in SKILL.md, which bloats context when the skill loads.
3. Second-person writing, such as "You should...", in place of imperative instructions.
4. Missing resource references, which leave Claude unaware that files in references/ or examples/ exist.

Each mistake comes with a bad and a good version side by side. Kwame asks her to check her draft against all four before review.